# Design Note: Storing Conversation State for the Claude Messages API

An application that uses Threads or `compaction` blocks with `POST /v1/messages` has to keep certain values between requests. A Thread is a conversation continued by naming an earlier response in `previous_message_id`. A `compaction` block is returned by the conversation and sent back in `messages`. The rules below follow from HTTP 400 codes reported in `error.details.error_code`.

**Keep only the newest pointer.** Each Thread response can be continued once. Reusing one returns `thread_already_continued`, so the store should overwrite the saved `id` with the Thread's most recent response `id` after each turn. The same habit suits compaction: more than one `compaction` block with content in `messages` returns `compaction_block_ambiguous`, and the one to send is the block returned last.

**Treat a `compaction` block as read-only.** Text in `content` that departs from what the `signature` recorded returns `compaction_content_mismatch`. A `signature` that fails verification returns `compaction_signature_invalid`. A `tool_changes` value unlike the one returned with the block returns `compaction_tool_changes_mismatch`.

**Fix the block's position in the request builder.** It goes first in the conversation and never in a `system` message; otherwise the API returns `compaction_block_misplaced`.

**Keep a Thread's fixed fields stable.** Certain fields must match across a Thread's turns. A difference from the stored value returns `thread_fingerprint_mismatch`, with each field named in the message. The client can send the stored values or, to change them, replay the full conversation with `thread: {"type": "create"}`. That second route means the application needs the whole conversation on hand as well as the latest `id`.